Every five minutes, a cron job at an e-learning company asks Claude Managed Agents whether the grading agent has a new version. When it finds one, it posts a note for the teaching staff. Nearly all of those checks find nothing, and the job never notices when a deployment has been paused.

Webhooks, notifications that the platform sends when something happens, make the cron job unnecessary. On June 30, 2026, webhook coverage for Claude Managed Agents was extended to three lifecycles: agents, deployments, and deployment runs. Developers could react without polling to a newly published agent version, a paused deployment, or a failed scheduled run.

The company subscribes its handler to the relevant types from the supported event types list, which groups them as Agent events, Deployment events, and Deployment run events. Agent events drive the staff note, and the other two groups drive alerts for pauses and failed runs.